**`source.application` and `source.client` cannot carry a security decision**

`source.application` and `source.client` describe where an Inference hooks request came from: the Claude product and the kind of app. Their role is advisory routing metadata. Each value can depend on what the app says about itself, and Anthropic does not verify such statements. For the AI security server that a Claude Enterprise organization runs to return allow or deny verdicts, these fields are not a trust boundary, and a security-critical policy decision should never depend on them alone.